**Briefing: CodeRabbit's Reported Results with Claude**

**The company.** CodeRabbit offers AI-powered code review built on Claude through the Claude Platform. It aims to speed up software development by automating review for organizations of very different kinds, from open-source projects up to Fortune 500 enterprises.

**The figures.** Anthropic's customer case study on CodeRabbit lists four results achieved with Claude:

| Measure | Reported result |
|---|---|
| Code delivery | 86% faster, from days to hours |
| Code review issues | Reduced by over 60% |
| Implementation rate of AI-powered fixes | 70% |
| Pull requests processed | Millions monthly |

Each figure measures something different. The 86% number concerns speed, with delivery time falling from days to hours. The reduction of more than 60% concerns the number of issues in code review. The 70% figure, which CodeRabbit reports, is the rate at which AI-powered fixes are implemented. The volume figure counts pull requests, the proposed code changes that developers submit for review, and the case study ties it to unified quality assurance and automated security checks.

**The platform features.** Alongside these results, the case study describes how the product fits into engineering work. One-click fixes enable rapid decision-making and faster bug resolution. Ticketing integrations with tools like Jira and Linear improve workflow efficiency. Engineering leaders get analytics dashboards and customizable reports to support data-driven decisions.

**Attribution.** All of these numbers come from Anthropic's case study on CodeRabbit, which does not identify the Claude model version involved.